A board-game rules helper in Go takes its Claude model name from a command-line flag, and the developer is about to write a big switch statement that turns each flag value into a special typed value. The Claude API Go SDK makes that step unnecessary. Its `anthropic.Model` type is only an alias for `string`, so the plain model id is already a valid value for the `Model` field of `anthropic.MessageNewParams`.

```go
modelID := "claude-opus-5-6" // or the value read from the flag

params := anthropic.MessageNewParams{
    Model:     modelID,
    MaxTokens: 16000,
    Messages: []anthropic.MessageParam{
        anthropic.NewUserMessage(anthropic.NewTextBlock("Explain how a tiebreak round usually works.")),
    },
}
```

A literal works the same way: `Model: "claude-opus-5-6"` selects Claude Opus 5.6. Typed `anthropic.ModelClaude*` constants do ship with the SDK, but selecting a model does not depend on them, and they lag model launches.